**The `assistant` message in a resuming request**

In Resumable Messages (beta, Claude API), the `assistant` message at the end of `messages` carries the complete blocks of a paused turn back to the API. There is one such message for the whole turn. The `content` of the first paused response goes into it, and blocks from every later response of the turn are added to that same message. When the paused turn has no complete block yet, `messages` is left as it is.